`max` is a level of the effort parameter, the setting that trades Claude's intelligence against token spend. On Claude Opus 4.8 it can produce performance gains in some use cases, which makes it worth testing on intelligence-demanding tasks. It has two possible drawbacks: the extra tokens it uses might bring diminishing returns, and the model at this level can sometimes be prone to overthinking.